Hold off on stopping the tunnel stack while custom connectors in claude.ai still point at the tunnel domain, because clearing those connectors is the first step in removing a Claude Enterprise MCP tunnel. It is a task for an Owner or Primary Owner, as are the later claude.ai parts of the removal. The place to do it is https://claude.ai/admin-settings/connectors, reached through **Organization settings > Connectors**.